The Email Marketing Skills - Automations.app plugin, which Poptin publishes in the Claude marketplace, has skills that write and skills that organize. On the writing side, they draft newsletters and promotions. For automated sequences, they map welcome flows, abandoned cart flows and win-back flows. They also group subscribers according to their behavior.